Before relying on a fixed token budget for Claude's reasoning, check both the model and the platform, because support is limited and comes labeled either available or deprecated. Claude Opus 4.6 on Claude Platform on AWS is marked deprecated, while Claude Opus 4.5 on the same platform is marked available. Models from Claude 4.7 onward return a 400 error for such a request. The legacy Messages API feature in question is extended thinking, requested with `thinking.type: "enabled"` and `budget_tokens`. Any model that accepts adaptive thinking should use that instead.